An attorney at a logistics company pastes in a large set of driver dispatch emails and wants a quick account of what came out of the review before her afternoon call. The internal-investigation skill in Anthropic's claude-for-legal repository (employment-legal plugin) tells Claude to close each document batch with a fixed report:

```
Document review complete.
Reviewed: [N] documents
Surfaced: [N] as potentially significant
Logged as reviewed / nothing significant: [N]
New evidentiary gaps identified: [N]

Surfaced items:
[list with one-line description and which pull criterion triggered]
```

Surfaced documents are those that met at least one pull criterion, the skill's written tests for significance. Evidentiary gaps are documents or sources that should exist but have not been found. From the list she can see each flagged email in one line along with the criterion that caught it.